# Design note: a shared Linux job that runs Claude Code in print mode

**Context.** Several engineers trigger the same non-interactive Claude Code job on a Linux build host. The job runs tests through the Bash tool, launches a long script in the background, and reports to an existing OpenTelemetry (OTEL) tracing setup. The design requires Claude Code 2.1.98 (April 9, 2026), which contained all four features below.

**Prompt caching.** Different users start the job, so caching across users matters. Version 2.1.98 added a print mode flag for improving it:

```bash
claude -p --exclude-dynamic-system-prompt-sections "Run the test suite and summarize failures"
```

**Tracing.** We want spans from the test runner to sit under Claude Code's own spans. Versions 2.1.97 (April 8, 2026) and 2.1.98 both listed the mechanism: when OTEL tracing is enabled, Bash tool subprocesses get a W3C `TRACEPARENT` environment variable, and child-process spans are parented to Claude Code's trace tree. The condition matters, so tracing is enabled in the job's configuration.

**Isolation.** The job sets `CLAUDE_CODE_SUBPROCESS_ENV_SCRUB`. On Linux, 2.1.98 tied subprocess sandboxing with PID namespace isolation to that variable. The isolation was released for Linux, so it should not be assumed on a developer's Mac.

**Limits.** To bound how many script invocations one session can make, the job also sets `CLAUDE_CODE_SCRIPT_CAPS`, added in the same release.

**Background work.** The long script emits events as it progresses. The Monitor tool, new in 2.1.98, was added for streaming events from background scripts, which fits this step.